Delete Bundle Domain, the beta Claude API method that deletes a Claude Tag Bundle Domain, can be called with curl:

```bash
curl https://api.anthropic.com/v1/organizations/claude_tag/bundles/$BUNDLE_ID/domains/$DOMAIN_ID \
    -X DELETE \
    -H 'anthropic-version: 2026-10-21' \
    -H 'anthropic-beta: experimental-claude-tag-2026-10-21' \
    -H "Authorization: Bearer $ANTHROPIC_API_KEY"
```

`$BUNDLE_ID` holds the Bundle's identifier and `$DOMAIN_ID` holds the Bundle Domain's identifier. The `-X DELETE` flag sets the HTTP verb, and the API key in `$ANTHROPIC_API_KEY` is sent as a bearer token in the `Authorization` header.